**Q: I just joined a team with a big unfamiliar codebase. Can I make Claude Code explain things as it goes, so I'm not simply receiving finished edits?**

Yes, by choosing an output style, which you set by running `/config` in Claude Code. The Explanatory style has Claude explain frameworks and patterns as it works, and it is great for new codebases like yours. The Learning style takes another approach and has Claude coach you through changes.

Pick Explanatory for explanations alongside Claude's work, and pick Learning when you want coaching. If neither fits, you can also create custom styles to adjust Claude's voice.